Prompt and output length optimization rests on a simple relationship in the Claude API: response time improves as the model has fewer tokens to process and fewer to generate. Input tokens and output tokens both count. The reduction has a condition, which is that high performance must be maintained. Reaching a good balance among prompt clarity, output quality and token count might take some experimentation.